**I attached a `fallback_credit_token` to my retries on the beta Claude Messages API. Direct calls show `usage.fallback_credit`, but my batch items don't. Why?**

Batch items accept the token, ignore it, and carry no outcome object, so what you see is the defined behavior. A `fallback_credit_token` is the opaque code from a refusal that refunds the cache-miss cost when you retry on the fallback model, and `usage.fallback_credit` reports what happened to it.

That field is present on every response to a non-batch request that carried the token, in either redemption mode: resending the same request body, or resending it with one appended `assistant` message holding the partial response. It is absent otherwise. To redeem the token, use a non-batch request within 5 minutes of the refusal.